**Which Claude API features would I give up by enabling citations?**

*Our service already counts tokens before sending, caches prompts, runs batches and enforces a JSON schema. I'd like to add source references without breaking anything.*

Three of those four carry on working. Citations, the Claude API feature that returns the document passages supporting each claim, is compatible with token counting, prompt caching and batch processing. The JSON schema is the exception. Structured outputs, set through `output_config.format`, cannot be used together with citations, and a request that has both receives a 400 error from the API. For any call that currently enforces a schema, you have to pick one: keep structured outputs and leave citations off, or enable citations and remove the format parameter.